On call one night, Samir sees that a service running Claude Code sessions failed to start on a new VM. He adds the missing secret file, starts it again, and now it fails while creating a directory, or so his runbook warns could happen after any earlier start.

The example `claude-runner.service` unit for a Claude Code self-hosted runner behind the self-hosted Agent Proxy (public beta) has three pre-start steps:

```ini
ExecStartPre=+/usr/sbin/nft list chain inet claude_runner runner
ExecStartPre=+/usr/bin/test -s /etc/claude/environment-secret
ExecStartPre=+/usr/bin/mkdir /var/lib/claude-runner-started
```

The secret must be in place before the unit starts, and the unit should start only once, because a second start fails at the `mkdir` line.

What Samir does next depends on history. If the first start failed before any session ran, he fixes the cause, removes `/var/lib/claude-runner-started`, and starts the unit again. Otherwise, he replaces the VM. The example is for Debian or Ubuntu on x86-64.